Paying twice for identical context is avoided when a forked subagent begins from its parent's cache. For long sessions, a cache lifetime of one hour, previously available to subscribers, can now also be set by developers working through API keys and cloud providers. Anthropic added both capabilities to Claude Code to make the cache more useful for delegated and long-running work.